A parent domain listed in `allowed_domains` or `blocked_domains`, the domain filters of Claude's web tools, includes its subdomains automatically: `example.com` covers `docs.example.com`. Writing `*.example.com` to get that effect is invalid. A subdomain entry is narrower. If `docs.example.com` is the only entry in the allowed list, results come from that subdomain and not from `example.com` or `api.example.com`.